# Troubleshooting: code that misreads responses after an Anthropic PHP SDK upgrade

Four December 2026 releases of the Anthropic PHP SDK changed the shape or spelling of response data. Match your symptom to a cause below.

**A plugin scan check never matches, and nothing is thrown.** In 1.21.0 (2026-12-14) the plugins field `content_scan.reason` turned into an enum, and its values moved from kebab-case to snake_case. A comparison against `credential-exposure` silently fails because the value is now `credential_exposure`. Rewrite every old string.

**Telemetry health fields are missing.** From 1.22.0 (2026-12-16), a beta telemetry destination reports `last_error`, `last_error_at` and `last_success_at` one level deeper. With the response decoded into an array:

```php
// Before 1.22.0
$error = $destination['delivery_health']['last_error'];
// From 1.22.0
$error = $destination['delivery_health']['traces']['last_error'];
```

After deleting a destination, look for `telemetry_destination_id`, which the API's response carries instead of `id`.

**MCP tool results are not always text.** Version 1.23.0 (2026-12-18) added images in the results of MCP (Model Context Protocol) tools, used by sending `mcp-client-2026-11-21` in place of earlier MCP beta headers. In the beta types, each item of `mcp_tool_result` content became either a text block or an image block. A loop that assumes text has to inspect each item's type first.

**Refusal fields are not where the code expects them.** Version 1.25.0 (2026-12-22) made `stop_details` a union in the beta types and added `schema_enforcement_failed` to those types. Determine the type of `stop_details` before reading the fields of a refusal.